After a merger, a freight-insurance company has a claims portal on .NET and a quoting engine on Java. Each team sets a condition before adding Claude. The .NET developers already code against `IChatClient` and target .NET Standard 2.0. The Java developers want calls that fit their existing asynchronous code.

Anthropic's C# SDK satisfies the first team. It is the NuGet package `Anthropic`, latest version `13.25.0`. It supports .NET Standard 2.0+ and integrates with `IChatClient`.

Anthropic's Java SDK satisfies the second. Its coordinates are `com.anthropic:anthropic-java`, latest version `3.27.0`. It uses the builder pattern, and its async support is based on `CompletableFuture`.

Both packages are general-purpose clients for the Claude Messages API, so each team installs the one for its own language. The two latest version numbers differ, and each belongs only to its own package.